Which parameters carry over to the second request of a server-stored conversation, and which disappear? If the opening request set `model="claude-opus-5-6"`, `max_tokens=16000` and a top-level `cache_control={"type": "ephemeral"}`, the follow-up sends those three again, unchanged. The system prompt and tool definitions are not sent again, so `system` and `tools` are absent. That split separates the create request from the continue request when you write message threads by hand on the Messages API under the `message-threads-2026-08-12` beta.